# Case study: one security review, three ways to ask Claude for it

Code security review recurs as an example in Anthropic's March 5, 2026 guide "Skills explained," and it shows how one task looks under three building blocks.

The first version is a prompt, written in natural language within a single conversation. The guide's sample opens, "Please conduct a comprehensive security review of this code." It lists what to look for, including injection flaws, authentication and authorization issues, broken access control and cryptographic failures. Each finding is to come with a severity of Critical/High/Medium/Low, a location given as line numbers or function names, an explanation, a fix recommendation and best practice guidance. A bracketed placeholder invites the user to describe the code's purpose, its language or framework and its environment. Further questions cover OWASP Top 10 vulnerabilities and dependencies with known vulnerabilities, and findings are to be ranked by severity and potential impact.

The second version is a Skill, a folder of instructions, scripts and resources that Claude loads when relevant. Anthropic advises this move once a request like "review this code for security vulnerabilities using OWASP standards" is being retyped across conversations.

The third is a subagent, a specialized assistant available in Claude Code and the Claude Agent SDK. Its configuration states what it does, how it approaches problems and which tools it may access. Delegation happens automatically according to the subagent's description, or on the user's explicit request. Anthropic's code-reviewer subagent has Read, Grep and Glob but neither Write nor Edit, so Claude can pass it modified code for quality and security review without risking unintended code changes.